If Update Workspace on Claude Platform recognizes a workspace ID yet refuses a new name for it, check whether the ID belongs to the one workspace that can't be renamed. That same workspace can't be archived or deleted, and access to it comes from organization roles instead of a membership list. It is the default workspace, present in every organization. The additional workspaces that an organization creates are where members, service accounts, Developer API keys, and resource limits can be assigned one workspace at a time.